**I guessed `CMA_LOGGING_FORMAT` as the env var for `logging.format` on self-hosted Claude Managed Agents. Is that the pattern?**

You're one underscore short. The name is `CMA_`, then the key in capitals, with two underscores standing in for each dot. That makes it `CMA_LOGGING__FORMAT`. By the same rule, `server.addr` becomes `CMA_SERVER__ADDR`, and `health.check_interval` becomes `CMA_HEALTH__CHECK_INTERVAL`, where the single underscore was already part of the key.

The dot has a meaning in the YAML settings file as well: each one marks a level of nesting. So `server.addr` is the `addr` key in the `server` section, and `logging.format` is the `format` key under `logging`:

```yaml
server:
  addr: 127.0.0.1:8400
logging:
  format: json
```